**Adjusting when Claude replies in a Slack channel**

If Claude answers too many or too few of a Slack channel's messages, a member of that channel can usually fix it directly, either in Slack or on the channel's Configure page. The exception is a scope where **Channel member edits** has been set to **Block**, which takes the change away from members. The Claude Tag control involved is called **How Claude participates**, and it is available on channels only.